Credential precedence is the order an Anthropic SDK follows when the code passes no credential for the Claude API. The C# SDK v13, the Go SDK v2 and the Java SDK v3 (through `fromEnv()`) take the first match from this list:

1. `ANTHROPIC_API_KEY`
2. `ANTHROPIC_AUTH_TOKEN`
3. `ANTHROPIC_PROFILE`
4. The workload identity federation variables
5. The active profile on disk

With the first two both set, the key wins and one warning appears: on stderr in C#, on `System.err` in Java, and as a logged message in Go.